**The per-client cached thread pool for async streaming**

The cached thread pool `Executor` of an Anthropic Java SDK client is where asynchronous streaming of Claude responses runs by default. It is dedicated to streaming and belongs to a single client. Because the streaming happens on that pool, the current thread is not blocked. No setup is involved in the call below.

```java
AnthropicClient client = AnthropicOkHttpClient.fromEnv();
client.async().messages().createStreaming(params).subscribe(chunk -> {
    IO.println(chunk);
});
```

This default holds until you configure a different `Executor`, either for one `subscribe()` call or through the client's `streamHandlerExecutor` method.